`BetaMessageBatchNewParams` heads the family of beta Message Batch types in the Claude Go SDK. These types are used with `client.Beta.Messages.Batches` when a batch of asynchronous Messages API requests needs a beta feature. The family includes:

- `BetaMessageBatchNewParams`, for creating the batch
- `BetaMessageBatchNewParamsRequest`, for one request in it
- `BetaMessageBatchNewParamsRequestParams`, for that request's parameters
- `BetaMessageBatchGetParams`, for fetching the batch
- `BetaMessageBatchResultsParams`, for retrieving results
- `BetaMessageBatchSucceededResult`, for a result that succeeded

Each is the `Beta` twin of the type with the same name minus the prefix.